**Test plan: connector sign-up with Continue with Claude**

This plan covers a connector that creates accounts through signing in with Claude, a beta Claude Platform feature whose behavior can change.

**Preconditions**

- The team has a Claude Console organization on the first-party Claude API (`api.anthropic.com`), which every developer of this feature needs.
- Anthropic has been asked to turn on the **Continue with Claude** dialog box. It stays off for a listing until that request is made.

**Cases**

| # | Situation | Expected result |
|---|---|---|
| 1 | A test user adds the connector from its listing. | The dialog box offers **Continue with Claude**. |
| 2 | A test user adds it from a suggestion in a chat. | The same dialog box appears. |
| 3 | The test user selects the option and approves. | The connector's authorization server, which handles its login, signs the person in with Claude and creates the account. The person returns to Claude with the connector connected. |
| 4 | Someone who isn't a test user tries while the app is new. | They can't sign in. A new app starts in testing, where only its test users can. |
| 5 | A member of a Claude Enterprise organization, or someone on the Claude mobile apps, adds the connector. | No dialog box appears. These are among the people who never see it. |
| 6 | A user without a Claude organization signs in, and the app asks only for the account identifier, email address and name. | No organization is required of the user, unless the app is limited to the developer's organization. |

**After launch**

Case 4 changes only once the team publishes the app and Anthropic reviews it. Rerun that case then, expecting people outside the test group to sign in.